The first offer email Claude drafted for Yuki, an office manager who handles hiring at a law practice, was fine but didn't sound like her firm. She also spent twenty minutes rereading every line, unsure where an error might hide.

Two habits in Claude Cowork improve the draft. For voice, Yuki drops an example she likes, such as a past candidate email that went over well, into the working folder Claude has access to. Claude then matches her structure and voice. For review, she appends one instruction to her prompt:

```
flag anything you're not confident about
```

That line tells her where to look first when she goes through the draft. The two techniques solve separate problems: the example shapes how the email, offer, and deck read, and the flagging request directs her attention during review.